**Surely `sam.lee+work@example.com` and `samlee@example.com` are one person? My auth library normalizes addresses like that, and I want it to match Sign in with Claude users to existing accounts.**

Treat them as different addresses. In the Sign in with Claude flow (beta), a loose match could let a user into someone else's account. The comparison against the ID token's `email` claim has two rules. First, lowercase only the letters A to Z in both addresses, without a built-in case function, which might change other letters too. Second, require the whole addresses to be identical, keeping dots and anything after a `+`.

A library that strips those parts breaks the rules, so don't let it link accounts by email. Library linking is acceptable only when it follows every rule of the account-linking step, these two included.